Review season is approaching at an insurance company, and a department manager asks the IT admin for a favor. He has heard that Claude can summarize what his team did with it, and he wants to use that summary to decide who earns a promotion.

The feature he means is smart reports in Claude Enterprise, where Claude reads a sample of a team's transcripts and groups the work into workstreams with spend, deliverables and points of friction. The admin should decline this use. Anthropic says smart reports "aren't for evaluating individual performance or making employment decisions." According to Anthropic, their purpose is to help an organization understand adoption and plan investment. The manager can use a report to see how his team has taken up Claude and to plan what to invest in next.